**What changes in my thread loop after enabling compaction?**

*Q: New to this. If I add the compaction edit to a Claude message thread, does every reply look different from now on?*

No. While input tokens stay under the trigger, a thread with the `compact_20260112` edit (beta) behaves as usual. Once they reach it, the API writes a summary and stops: `stop_reason` is `"compaction"` and the response holds a `compaction` block. Other blocks, such as ones from server tools, can appear next to it, so search the content for the block. Then inspect its `content`. A `null` value means no summary was produced, and you must not start a new thread from it, since that thread would hold none of the conversation. `stop_reason` is `"refusal"` if safeguards blocked the summary.